Working alone on a podcast show-notes generator, a developer signed up for the Claude Console as an individual. He wants a weekly script that reports how many tokens the product consumed, but he can't create the administrative key that it calls for.

Usage reports from the legacy Usage and Cost API, such as `/v1/organizations/usage_report/messages`, are part of the Admin API and require Admin API credentials. An individual Claude Console account can't create an Admin API key, the key type that looks like `sk-ant-admin01-...`.

The account must first set up an organization, which is done on the Organization settings page of the Claude Console at `platform.claude.com/settings/organization`. With a Claude Console organization in place, the Admin API can be used with it. Since his script is a new integration, the recommended choice is the Usage and Cost Analytics API (beta), which also accepts an Admin API key.